**Finding out whether Claude is good at your task**

Claude might excel at drafting marketing copy yet need more guidance for technical documentation in your particular domain, because every person's work is different. Testing it systematically on the tasks you care about tells you where it contributes most, where extra context or examples are required, and how far to rely on it for work that repeats. Tests of this kind are called evals, an abbreviation of evaluations.